Priya, a release manager, scrolls through her team's Slack channel and notices that Claude seems to post under several names. One message is from "Claude", and another is from `Claude [debugging a failing deploy]`. She wonders whether someone installed the app twice.

Both come from Claude Tag, and the display name shows which kind of work produced the reply. The name "Claude" alone marks a reply from Claude's ambient presence in the channel, which includes unprompted replies to messages nobody tagged it in. "Claude" followed by a short task description in square brackets marks a reply from a working session, which handles that task in its thread when a request needs investigation, tools, or a longer exchange.

The bracketed description changes with every task, so tomorrow Priya might see `Claude [reviewing the launch checklist]` or `Claude [summarizing customer feedback]` instead.